About 45 seconds and 75+ minutes are two thresholds that arrived with Claude Code 2.1.84. The shorter one applies to background bash tasks: a task that seems stuck on an interactive prompt produces a notification after roughly that long. The longer one targets unnecessary token re-caching on stale sessions, since a user returning after that gap is nudged toward `/clear` by the idle-return prompt.